Running a Tres Finance commit, the on-chain data collection step, across every wallet in the org takes no list of wallet IDs. The variable of the `triggerCommit` GraphQL mutation that would hold the list is set this way:

```
internalAccountIds = null
```

Passing `null` and leaving the field out of the mutation variables are both accepted ways to do it. The setting follows from the user's answer to "Which wallets should I collect data for?", where the options are all wallets or specific wallets. That question is Step 3 of the tres-data-collection-commit skill in the TRES Finance plugin for Claude Code.